Wen is a research assistant with a standard account on a lab-issued MacBook that only she uses. She has no administrator password, and she is tired of filing a ticket whenever an app needs a newer version. She asks IT whether the Claude app can be set up so she can keep it current herself.

It can, and the install location decides it. Claude Desktop for macOS can be installed in `~/Applications`, the Applications folder that belongs to the user. From there, users can update it without administrator privileges.

The alternative, the system folder `/Applications`, would not work for Wen, because updating there takes administrator access plus write permissions to `/Applications`, `Claude.app` and all contained files. The advice differs for shared machines, where administrators should disable auto-updates via enterprise policies and manage updates centrally through their device management (MDM) solution.